**My hunch is that one server-side summarization costs more than one round of screenshot pruning. Does the computer-use-best-practices README back that up?**

It does. The README of this Anthropic quickstart calls summarization the more expensive event. It is a full extra API turn, with the entire conversation going in and a multi-paragraph summary coming out, and the next turn begins with a cold cache because the prefix is new. A rollover, the moment when the `"interval"` strategy drops its kept-image count back down, only re-processes the suffix that changed and generates no output tokens.

The README adds a caveat. Pruning is much faster and cheaper in the short run but may cost more across many future turns, since it never deletes user/assistant messages, and those can accumulate.